Marcus, a technical writer who keeps documentation in git, wonders how Claude could write a sensible commit message when he has typed only a slash command and said nothing about his edits.

In the commit-commands plugin from Anthropic's anthropics/claude-plugins-official repository, the `/commit-push-pr` command file answers this with a Context section. It supplies the repository state through inline shell commands written with the !`command` syntax:

```
- Current git status: !`git status`
- Current git diff (staged and unstaged changes): !`git diff HEAD`
- Current branch: !`git branch --show-current`
```

The first line provides the current status, the second the staged and unstaged changes, and the third the current branch. The task that follows opens with "Based on the above changes:", so the steps Claude is told to take rest on this information about Marcus's repository.